`pagingEachItem()` in the PHP SDK and `auto_paging_each` in the Ruby SDK are how those languages fetch further pages from Claude Platform's Usage and Cost Analytics API (beta). The other SDKs and the `ant` CLI fetch them for you as well. curl leaves the loop to you: while the response has `has_more` set to true, send the same parameters again plus the returned cursor.

```
GET /v1/organizations/analytics/usage?starting_at=<start>&group_by[]=model&page=<next_page>
```